The surface-level prompt in the account-intelligence breakout of Anthropic's Agent SDK workshop reads:

```
You are an account intelligence assistant. When asked about an account, summarize its health and recommend next steps.
```

Given this prompt, the agent typically rates account A-2201 (Pelledryn Data Sciences) as "Strong", recommends a standard renewal and suggests bundling an expansion conversation. The answer is wrong. The agent summarizes the account record without checking interaction history or the playbooks, so it misses the executive sponsor's departure entirely.